**We call Claude through a cloud provider. Is compaction that preserves recent turns limited to Anthropic's own API?**

No. Keep-tail compaction, which summarizes a conversation's older turns and sends the newest ones verbatim after the summary, is offered on six platforms, in beta on each:

- Claude API
- Amazon Bedrock
- Amazon Bedrock (`bedrock-runtime`)
- Claude Platform on AWS
- Claude Models on Google Cloud (Google managed)
- Microsoft Foundry

The beta's name is `compact-2026-09-04`. One platform has a specific rule: on `bedrock-runtime`, you reach the feature through the InvokeModel API, and the beta goes in the request body. Model coverage is not identical everywhere, so confirm that your model is supported on your platform. For example, Claude Opus 5.6 is listed for the Claude API and `bedrock-runtime`, but not for Amazon Bedrock's other listing.